The Quartr plugin in the Claude marketplace lists three keyword tools, named `list_keywords`, `create_keyword` and `update_keyword`. They are the last three entries under Tools on Quartr's listing, following the tools for companies, events, documents, financials and watchlists. Quartr is described there as financial data and AI infrastructure for company research.